**Authentication for Create Federation Issuer**

The Claude API's Create Federation Issuer endpoint (`POST /v1/organizations/federation_issuers`), which registers a trusted OIDC issuer, accepts only an OAuth access token carrying the `org:admin` scope. Such a token comes from one of two places: the command below, or a workload identity federation rule. Admin API keys are not accepted by this endpoint.

```bash
ant auth login --scope org:admin
```